A simple, low-impact tool call that consumes a large number of tokens runs against what Anthropic expects of MCP (Model Context Protocol) servers in its directories for Claude, since token use should scale roughly with how complex or impactful the task is. Letting users leave out response text they do not need is expected where feasible. Failures get attention too: a server has to deal with errors gracefully and return useful feedback, not a generic message. Token frugality and error handling are both MCP server requirements in the Anthropic Software Directory Policy.